Which design decisions let Claude Sonnet 5 hold up in production under sustained, high-volume agent work? Teams from Zed and ClickHouse each address that question from their own use of the model. They also describe what Sonnet 5 unlocked, where it altered what they were able to ship, and which things worked and which did not. These accounts are given in Anthropic's webinar "Production-Grade Agents on Claude Sonnet 5: Live with Zed and ClickHouse".